End customers who use a developer's Claude-powered product have a matching type of user profile on Claude Platform, where a user profile is the record that attributes Claude API requests to one customer. The type is called `application`. Developers get it without asking for it by name: when a `POST /v1/user_profiles` request carries no `access_type`, the profile it creates is an `application` user profile.